**After editing the Application's values, what comes next?**

Changing the values in the Application is only the first of three steps when Argo CD deploys a Claude Enterprise MCP tunnel. The second is a sync that you start manually, and the third is following the rollout with `kubectl`. Some tunnel tasks list nothing specific for Argo CD, or for `kubectl apply` and Kustomize. In those places the instructions to follow are the Helm instructions.